**Q: Getting `403` from the Plugins API on `POST /v1/organizations/plugins/{plugin_id}` for some plugins, though the same key works on others. Bad scope?**

Check `owner.type` before the scope. If it is `user`, the plugin lives in a Claude Enterprise member's personal marketplace, and the API answers `403` to two operations on it: choosing the served version (the version that members get) and uploading a version. Only the plugin's owner can choose its served version, and they do that in claude.ai. Other operations remain open to you on such a plugin. You can read its details and download its files, and you can delete it provided its marketplace is `manual` (uploaded) rather than synchronized from Git.